"I'll know when the invoice arrives" was the plan for a pub quiz generator whose long question-writing brief had just been marked for reuse. The developer sends raw HTTP requests to `claude-opus-5-6` and has no quicker way to tell whether the change did anything.

The answer is already in every reply. A Claude Messages API response reports prompt caching activity under `usage`, in two fields: `usage.cache_creation_input_tokens` and `usage.cache_read_input_tokens`. These are the fields for verifying that a request carrying `cache_control` gets cache hits. With the JSON reply captured in a shell variable named `response`, `jq` extracts both:

```bash
echo "$response" | jq -r '.usage.cache_creation_input_tokens'
echo "$response" | jq -r '.usage.cache_read_input_tokens'
```

`jq` is the right parser here. `grep` and `sed` should be avoided, because JSON strings can contain any character and regex parsing breaks on quotes, escapes or multi-line content.